At a photo-printing lab, the order-status MCP server lives at `https://10.0.4.12:8443`, reachable only from the office network. The owner now wants partner shops' Claude agents to connect with tokens of their own.

Workload authorization grants in Claude Managed Agents (beta, by request) provide that sign-in: Anthropic presents a signed JWT for the agent, and the lab's OAuth server returns an access token. The MCP server has to meet three prerequisites first:

1. Its URL is public, uses `https`, and is on the default port.
2. Its transport is streamable HTTP.
3. It implements MCP authorization, as specified at https://modelcontextprotocol.io/specification/2025-11-25/basic/authorization.

The lab's server fails the first requirement twice, since the address is private and the port is 8443. It needs a public URL such as `https://mcp.example.com/mcp`.